**Public channels in Claude Tag**

A public channel is where you ask Claude, through Claude Tag, to use your team's tools on work that colleagues can see, correct, and continue. The work done there belongs to the team, and others in the channel can steer it. Whatever Claude learns in a public channel helps everyone in that channel. For that reason, if a request would fit in more than one place, the public channel is the one to choose.